Signatures on Claude API thinking blocks, which encrypt the full reasoning, work across platforms. Two limits narrow that portability. Blocks from some models function only in the account that produced them or in a linked account. On models with preserved thinking, each block is also tied to what came before it in the request: the system prompt, the tools and the earlier messages.